**Q: Can the bucket's account and region wait until we're midway through EFS setup? We haven't decided yet.**

Decide them before you start. For Enterprise Frontier Safeguards (EFS, in beta) on Claude Platform on AWS, choose the cloud account for your Amazon S3 bucket and a region from the supported AWS regions up front. Anthropic recommends `us-east-1` for the bucket. While you're picking the account, find out whether your AWS organization uses resource control policies (RCPs) to block outside accounts. If it does, request an exception for Anthropic's AWS account early, because Anthropic reads and writes the bucket and needs access to it.